The volunteer secretary of a community garden has no budget and needs to prepare a plot roster, a short presentation and a newsletter. Claude's Free plan covers tools for this kind of work. Anthropic's pricing page lists chat on web, iOS, Android and Desktop, so she can use her laptop or her phone. It also lists creating Artifacts, along with Claude Design, Claude Docs, Claude Sheets, Claude Slides and Claude Whiteboards.

Free further includes connectors, creating and editing files with code execution, desktop extensions, incognito chats, memory, skills, user preferences, voice mode and web search. One feature has a numeric cap: Free allows up to 5 projects, where Pro, Max and Ultra simply list projects as included. If she gives the roster, the presentation and the newsletter a project each, she has two left.